Dance studios pay for Claude usage in a class-description writer. After tightening billing so that only a studio's own credential can charge it, the lead engineer sorts the back-end jobs into those that survive and those that break.

The tightening was turning on `disable_operator_only_auth` in Linked billing, part of the Claude Platform OAuth beta. The operator service account, your app's own credential, is restricted rather than shut off:

- The onboarding job that manages user profiles for studios still works.
- Internal requests that the company pays for itself still work.
- A job that uses the service account alone and sets `bill_to: "user_profile"` in `billing_policy` for a linked studio is refused with `403 user_profile_not_billable`.

Jobs in the last group must send the studio's OAuth access token. On `/v1/messages` and `/v1/chat/completions`, that token alone bills the studio, with no `billing_policy` needed.